Before adding a new connector to the team's AI assistant, a developer likes to write down exactly which callable functions it exposes, so teammates recognize the names when they appear. This week the connector is the Smartling plugin from the Claude marketplace, an MCP server that brings Smartling's translation and localization tools into the assistant.

The listing shows seven tools:

```
smartling_execute_read_only_tool
smartling_execute_write_tool
smartling_get_tools_definition
smartling_list_skills
smartling_list_tools
smartling_load_skill
smartling_search_tools
```

Every name begins with the prefix `smartling_`, which makes them easy to spot. Two of the names start with `smartling_execute_`, one ending in `read_only_tool` and the other in `write_tool`. Two mention skills, `smartling_list_skills` and `smartling_load_skill`. The remaining three are `smartling_get_tools_definition`, `smartling_list_tools` and `smartling_search_tools`. The developer copies all seven into the team's notes.